**Object entries in `allowedEgressHosts`**

In Claude Desktop 20.3155.0 or later on third-party (3P), an entry in the `allowedEgressHosts` egress allowlist can be an object with `host` plus at least one of two members. `tools`, set to `["WebFetch"]`, opens the host to the Web Fetch tool and not to shell commands; omitting it opens the host to both. `surfaces` takes `"claude"` for the Claude tab and `"code"` for Code sessions; omitting it applies the entry in both. A Web Fetch-only entry changes nothing in Code sessions, where the list doesn't limit Web Fetch. Earlier versions ignore objects.

```json
{ "host": "docs.example.com", "tools": ["WebFetch"] }
```